# Client ID Metadata Documents: what an MCP authorization server must weigh

In Model Context Protocol (MCP) authorization, specification version 2026-07-28, an authorization server can implement Client ID Metadata Documents. These are client metadata documents that the server fetches, defined by the OAuth Client ID Metadata Document specification. An authorization server that implements them MUST consider the security implications detailed in Section 6 of that specification. MCP names three key considerations: protection of the authorization server against abuse, risks from `localhost` redirect URIs, and trust policies.

**Abuse protection.** An authorization server that fetches metadata documents SHOULD consider Server-Side Request Forgery (SSRF) risks. The OAuth Client ID Metadata Document specification describes them under "Server Side Request Forgery (SSRF) Attacks".

**Localhost redirect URIs.** Client ID Metadata Documents cannot, by themselves, prevent impersonation of a `localhost` URL. Three rules of different strength apply to the authorization server:

| Level | Rule |
|---|---|
| MUST | Clearly display the redirect URI hostname during authorization |
| SHOULD | Display additional warnings for `localhost`-only redirect URIs |
| MAY | Require additional attestation mechanisms for enhanced security |

Showing the hostname is the mandatory rule of the three. The extra warning is recommended, and attestation is left to the implementer's choice.

**Trust policies.** When deciding which Client ID Metadata Documents to accept, an authorization server MAY apply trust policies based on domain. Sections 6.4 and 6.8 of the Client ID Metadata Document specification describe such policies. They are optional in MCP, whereas considering the implications in Section 6 is required of every authorization server that implements these documents.